Setlists for a concert fan site are extracted by Claude from reviews, and the PHP developer wants every song entry shaped alike. A docblock saying `string[]` on the songs property left the elements undefined in the schema.

For structured outputs, the Claude PHP SDK adds an `items` schema, which describes each element, to an `array` property only when the element type is a nested `StructuredOutputModel`. Scalar arrays such as `string[]` or `int[]` emit an unconstrained `{"type":"array"}`. Wrap each entry in a model and declare it with `#[Constrained(itemClass: MyModel::class)]` or a `/** @var MyModel[] */` docblock:

```php
class Song implements StructuredOutputModel
{
    use StructuredOutputModelTrait;
    public string $title;
}

class Setlist implements StructuredOutputModel
{
    use StructuredOutputModelTrait;

    /** @var Song[] */
    public array $songs;
}
```

Writing `#[Constrained(itemClass: Song::class)]` above `$songs` is the attribute alternative.